Restaurants license a menu-translation service built on Claude Sonnet 5.6. It handles tricky dish names carefully, then lowers effort for price and layout edits. A new client on Amazon Bedrock asks whether that behavior will carry over.

The answer depends on which Bedrock offering the client uses. Lowering effort mid-conversation with the cache intact is per-message effort, a Messages API beta enabled by `mid-conversation-output-config-2026-07-01` and triggered by an empty `system` message holding `output_config.effort`. Sonnet 5.6 is listed on Amazon Bedrock (`bedrock-runtime`), where the beta value belongs in the request body's `anthropic_beta` array. Its one gap is the other Amazon Bedrock list, which holds only Claude Fable 5.1, Mythos 5.1 and Opus 5.5.

Every other platform covers Sonnet 5.6: the Claude API, Google Cloud (both managed options), both Microsoft Foundry hostings and Claude Platform on AWS.